A threshold, a bar, a definition of success or another figure set by the person's request must not appear in the public restatements of claims, the fields `public_claim` and `public_context`. The rule covers content whose only origin is the request file `question.md` or the background supplied in the `intake/` folder, and its aim is that nothing confidential leaves the project. It is stated in the claim-extraction prompt of Anthropic's Clinical Trial Forecast skill.